**Q: I'm new to this and trying to understand the openshell-policy example in claude-quickstarts. Suppose the same session's work item gets delivered a second time while the worker is still going. What happens to that second delivery?**

It waits. The script `on-work.sh` takes a per-session lock and holds it for the worker's whole life. When a work item is redelivered for a Claude Managed Agents session that is still live, the second delivery cannot get the lock, so it blocks the poller that received it. The block lasts up to 300 seconds, and then it gives up. The quickstart's architecture document records this behavior among its open points under the heading "A redelivered work item waits."